**Finance asked me to cite a URL for Claude API prices instead of the numbers I typed into chat from memory. Which one do I give them?**

Send them https://platform.claude.com/docs/en/about-claude/pricing. That is the Pricing page of the Claude Platform documentation, where the full price list is published, batch discounts and prompt caching rates included.

It helps to explain the unit first: prices are quoted per MTok, meaning per million tokens, with separate figures for input and output. Claude Mythos 5, which requires verification through one of Anthropic's programs, costs $10 / MTok for input and $50 / MTok for output. Base prices differ a lot between models. Claude Opus 5.6 is $4 / $20 and Claude Sonnet 5.6 is $2 / $10, so state which model each cited figure belongs to.